**Worked Example: Adding an Optional Strict Check to a Claude Code Plugin**

A plugin author wants a validation hook that does its work only when a project opts in. The hook-development skill in the plugin-dev plugin (anthropics/claude-plugins-official) offers a flag-file pattern for this, and the author places it in `scripts/validate.sh`:

```bash
#!/bin/bash
# Only active when flag file exists
FLAG_FILE="$CLAUDE_PROJECT_DIR/.enable-strict-validation"

if [ ! -f "$FLAG_FILE" ]; then
  # Flag not present, skip validation
  exit 0
fi

# Flag present, run validation
input=$(cat)
# ... validation logic ...
```

`$CLAUDE_PROJECT_DIR` is the project root. When `.enable-strict-validation` is absent there, the script ends with `exit 0`. When the file is present, the script reads its input with `cat` and validates it.

Next the author tests the command hook directly, as the skill shows, by feeding it sample JSON and reading `$?`:

```bash
echo '{"tool_name": "Write", "tool_input": {"file_path": "/test"}}' | \
  bash ${CLAUDE_PLUGIN_ROOT}/scripts/validate.sh

echo "Exit code: $?"
```

To check that a hook emits valid JSON, the skill captures `output=$(./your-hook.sh < test-input.json)` and runs `echo "$output" | jq .`.

The author then adds the hook to `hooks/hooks.json`, but the session that is already open ignores it. This matches the skill's warning that hooks load at session start and cannot be hot-swapped. Edits to `hooks/hooks.json`, new scripts, and changed commands or prompts all wait for a restart.

Following the skill's procedure, the author exits the session, starts Claude Code again with `claude` or `cc` so that the new configuration loads, and tests the hook with `claude --debug`.